To see where a Radix deal's occupancy is headed in 30, 60 and 90 days, Claude can project forward from the most recent rent roll (the property's list of units and leases). The projection counts committed changes and nothing else. A signed future lease is treated as a scheduled move-in, for example, and a notice to vacate as a confirmed move-out. This view is produced by `occupancy-forecast`, one of the skills in the Radix Underwriting plugin.